Off until the individual user turned it on, and available at the admin's discretion: that was how organizations got Claude's memory when Anthropic announced it on August 25, 2026. The default was subsequently changed to on in an update that reached only the members of most organizations created on or after October 31, 2026 (Pacific Time). Both the original arrangement and the update concern Claude's Team and Enterprise plans.